**From Financial Model to Final Report: A Sequence**

Valuation sits in the middle of the initiating-coverage skill, which belongs to the equity-research plugin in anthropics/financial-services. Its work moves through the tasks in this order.

**Task 2, Financial Modeling.** This task produces the Excel model `[Company]_Financial_Model_[Date].xlsx`. Task 3 must not start until it is complete.

**Task 3, building the valuation.** The quality checks require at least two methods, with discounted cash flow (DCF) and comparable companies as the minimum. The weighting between methods must be explained and appropriate, and the result must be a low/base/high range, not just a point estimate. Bull, Base and Bear scenarios are analyzed, sanity checks are performed, and every assumption is documented with its rationale. The DCF sensitivity analysis should span ±200-300 basis points for the weighted average cost of capital (WACC) and ±100 basis points for terminal growth, and the success criteria ask for 2-way tables.

**Task 3, storing the numbers.** Instead of opening a separate Excel file, Claude adds tabs to the Task 2 model so that all quantitative data stays together. The five tabs cover the DCF with full calculations, sensitivity analysis, comps with peer data, precedent transactions where applicable, and the valuation summary.

**Task 4, Charts.** The valuation becomes DCF sensitivity heatmaps, scenario comparison charts and the valuation football field, which displays each method's range from low to high.

**Task 5, Report Assembly.** The valuation analysis is integrated into the final equity research report. That report's investment recommendation rests on the price target and recommendation from Task 3.